Storing 8,000 tokens in the prompt cache on the Claude API takes 10,000 tokens of committed input capacity with a 5-minute TTL (time to live), or 16,000 with a 1-hour TTL. Reading the same 8,000 tokens back takes 800, and sending them as ordinary input takes 8,000. These results come from the burndown rates for Priority Tier, the legacy tier for organizations with an existing commitment: 1.25 or 2.00 tokens per cache-written token, 0.1 per cache-read token and 1 per ordinary input token.